The real-matter check in the flashcards skill of Anthropic's law-student plugin tells Claude to stop when a student's question sounds like a real situation and not a hypothetical. It lists signs to watch for: real names, real addresses, real dates, specific dollar amounts, phrases such as "my landlord/boss/parent/friend" or "I got a ticket/letter/notice", and deadlines measured in days. A single one of these is enough to trigger the check.